Suppose a PHP application has three product descriptions for Claude to rewrite and wants to send them as a single batch. The Claude API offers the Message Batches API for this. Each rewrite becomes one array entry, the entries go into one outer array, and that array is handed over under the argument name `requests:`. The Claude PHP SDK call that receives it is `create()` on `$client->messages->batches`.

```php
$batch = $client->messages->batches->create(requests: [
    ['customID' => 'product-1', 'params' => [...]],
    ['customID' => 'product-2', 'params' => [...]],
    ['customID' => 'product-3', 'params' => [...]],
]);
```